**I'm about to try a different model and system prompt on my orchestrator, which spawns several subagents. Anything to check before the first hill-climbing round?**

Check two things. First, confirm that the parameters you plan to iterate on (model, effort, prompt) actually reach every subagent in your Claude-powered app. Setting them on the parent doesn't prove that they propagate. Second, confirm that your traces capture the subagents' turns as well as the top-level agent's. The failure you're guarding against is silent: a knob that doesn't propagate gives no warning, and each round of the edit-and-re-run loop spent turning it is a no-op. Do this verification before round 1 rather than after several flat results.